An automation integrator opened a client's plant profile and found a stored floor plan section with a machine table but no line giving its version. The table also lacked two columns he expected. He wanted to know what the next daily report would make of it.

In the claude-for-manufacturing plugin, the floor layout contract answers this. When the `Layout version` or `Contract version` line is absent, `daily-production-report` reads the layout as version 1. Two defaults follow. Machine rows with no `Read` column, which marks a label as `clear` or `unsure`, count as `clear`. Rows with no `Status` column count as `proposed`. Only `confirmed` rows draw figures, so those machines show no figures until someone confirms them again. A current layout carries both header lines:

```
- **Layout version:** 1
- **Contract version:** 2
```